Requests from Claude to a climbing gym's membership server have begun failing, and the setup is a single host with no Kubernetes pods to inspect for readiness. The gym's Claude Enterprise MCP tunnel runs on Docker Compose, where the first point of failure, the tunnel client's connection to Anthropic, is checked with the `doctor` command. That command is given in the troubleshooting case for a tunnel client that never connects. Like other Compose diagnostics, it runs in the install's deployment directory unless a step says otherwise.

The developer then follows the case matching the result, and a pass counts as a result too, so a passing `doctor` run still has a case to follow. The later points to check are the TLS handshake between Anthropic and the proxy, then the proxy's routing to the MCP server. Research preview tunnels need release 3.0.0 or later.